**Q: Our `allowedMcpServers` list leaves out one server from `managed-mcp.json`, yet it loaded after we upgraded Claude Code. Doesn't the allowlist block everything that isn't on it?**

Not for one kind of server any longer. Claude Code 2.1.305 (October 20, 2026) changed `allowedMcpServers` to stop filtering stdio MCP servers in `managed-mcp.json` that use `${VAR}` only in their `env`. A server that matches that description and was missing from your allowlist loads once you upgrade. To keep it off, add it to `deniedMcpServers`. Admins should go through `managed-mcp.json` before rolling out 2.1.305 or later, find stdio servers whose only `${VAR}` use is in `env`, and deny any that should stay off.